**Suggested tables in the Zoom plugin's database integration example**

The database integration example in the team-chat skill of the Zoom plugin, a partner-built Claude plugin in the anthropics/knowledge-work-plugins GitHub repository, suggests three database tables for a stateful bot, that is, a bot that stores state. Each table is listed with its columns:

- `installations` (account_id, bot_jid, created_at)
- `users` (zoom_jid, internal_user_id)
- `workflows` (workflow_id, status, payload_json)

These appear under the heading "Suggested Tables", so they are offered as a suggestion.